**Q: Once a standard is picked, what does the lesson plan skill actually keep from it? And what if the standard has parts a, b, c?**

The `k12-lesson-plan-creation` skill in anthropics/k12-teacher-skills extracts three things from the chosen standard: the verbatim statement text, its `code`, and its `caseIdentifierUUID`. The last one is an identifier that has to be stored, because the skill says it is required for all subsequent calls to the Learning Commons Knowledge Graph. For a statement with lettered sub-parts, the verbatim quote covers the sub-part or sub-parts that the lesson targets, and the parent standard is named by its code.